# Questions and answers: Claude Code with feature-flag fetching off

Feature flags are switches Claude Code fetches from Anthropic to turn certain features on. These answers describe sessions that skip the fetch.

**Which commands stop working?**
You can't run `/access`, `/big-bets`, `/claude-approvals`, `/eval-builder`, `/project`, `/tags`, `/import` or `claude import`, or ultrareview. `/skill-doctor` won't run, and its report won't open in the **Stats** tab of `/plugin`. On Pro, Max, and Ultra plans, `/restart` is unavailable.

**Do `/ship` and `/steward` work?**
Only with Claude Code v2.1.331 or later on a third-party provider or in a Claude apps gateway session.

**What about notifications?**
`/notifications` can't be run, `showNotificationPreviews` can't turn on previews, and mobile push notifications can't be enabled in `/config`.

**Can I still use Remote Control?**
Not when `CLAUDE_CODE_DISABLE_FEATURE_FLAGS` or `CLAUDE_CODE_DISABLE_NONESSENTIAL_TRAFFIC` is set.

**Can my sessions message one another?**
Sessions on one machine can. Messaging sessions beyond this machine fails when Remote Control is unavailable.

**Is cloud work affected?**
Yes. `claude --cloud` can't upload your local repository, and you can't save an auto-compact window for cloud sessions from the terminal or VS Code.

**Why don't the effort level keyboard shortcuts respond?**
With a Claude subscription or an Anthropic API key, they need the fetch.

**Anything else?**
Computer use from the CLI, channels, archiving from the session picker, and turning on the You should know mod all require fetched flags.